**Q: My Claude Code session is getting close to full, and I still need Claude to dig through a big pile of files. I don't care about watching the search, I only want the answer. What should I use?**

Hand that work to a subagent, an isolated worker with its own context window. It can read dozens of files or run extensive searches, and your main conversation receives only a summary, so the digging doesn't consume your main context.

Your situation matches the cases where a Claude Code subagent makes sense: you need context isolation, your context window is filling up, or the intermediate work doesn't have to remain visible. Keep in mind that the summary is all your main conversation gets from the subagent.